The equivalent API request is something the Claude Console shows during configuration in its agent builder, a beta tool for Claude Managed Agents. As the developer sets the model, system prompt, MCP servers, tools and skills, Console displays the request that corresponds to that configuration. When the developer is satisfied with the agent, the request can be copied and placed in code.